An engineer at a podcast-advertising copy tool prides herself on never opening a web dashboard. She has registered two clients' buckets by script, one on AWS and one on Google Cloud, and has begun hand-writing infrastructure files for the clients to apply.

She can stop writing them. With Enterprise Frontier Safeguards (EFS) on Claude Platform, the material that a customer runs comes from the Claude Console, even when the bucket was registered through the Admin API.

For the Amazon S3 client, she gets the setup file and its commands from the Console. For the Google Cloud Storage client, she gets the Terraform file and two `terraform` commands, which carry that customer's user profile ID. Each client runs what it receives and confirms. She then activates each bucket with the Admin API, after a 10-minute wait in the Google Cloud Storage case.